`seenEventIds` is the name of the in-memory Sets that the Slack × Claude Managed Agents quickstart bridge (`managed-agents/slack` in anthropics/claude-quickstarts) uses to dedupe webhook events. Deduping is needed because both senders retry: Anthropic resends a failed delivery with the same top-level `event.id`, and Slack resends with the same `event_id` inside the body. For production, the quickstart's `skill.md` says to replace these Sets with Redis or a database, which provides idempotency across multiple instances.